**Q: I've always thought a protocol deviation means a mistake made by the investigator or site staff. If a participant is the one who doesn't comply, the clinical-trial-protocol skill's template wouldn't count it, would it?**

It would count. The example text in `FDA-Clinical-Protocol-Template.md`, from the clinical-trial-protocol skill in Anthropic's anthropics/healthcare repository, defines a protocol deviation as any noncompliance with the clinical trial protocol, with International Conference on Harmonisation Good Clinical Practice (ICH GCP), or with Manual of Procedures (MOP) requirements. It states that the noncompliance may be on the part of the participant, the investigator or the study site staff. When deviations occur, the site is to develop corrective actions and implement them promptly. This definition is sample wording that can be customized.